**I saw a `condition` matcher on Anthropic federation rules and guessed it takes a regex. What syntax is it really?**

It takes an expression in Common Expression Language (CEL), not a regular expression. The expression reads claims from the workload's identity token through the `claims.` prefix. This one checks the project claim:

```text
claims.google.compute_engine.project_id == "my-project"
```

For Google Kubernetes Engine (GKE) with Workload Identity, the practical use is scoping Claude API access to a specific cluster or node pool. A GKE token includes `google.compute_engine.project_id`, `google.compute_engine.zone` and `google.compute_engine.instance_name`, and the `condition` in your Workload Identity Federation rule can reference them. Make sure the pod requests its Google token from the metadata server with `format=full`, since that is the form of GKE token that includes these claims.